**Script paths that work wherever a skill is installed**

A custom skill for Claude can end up installed in different locations, and the instructions in its `SKILL.md` still have to lead Claude to the scripts bundled in the skill's folder. To make a script's path resolve regardless of the install location, begin it with `${CLAUDE_SKILL_DIR}` and follow with the script's place inside the skill. A step that runs a bundled Python color check reads like this:

```markdown
4. Before you finish, run `python3 ${CLAUDE_SKILL_DIR}/scripts/check_contrast.py` on any color pairs you chose.
```